Zoom Mail's API scopes begin with the prefix `email:` in the granular OAuth scopes reference of the Zoom plugin, which sits in Anthropic's knowledge-work-plugins repository. Examples are `email:read:draft`, listed for getting a specified draft email, and `email:write:send_msg`, listed for sending out an email. The Zoom Events Tickets and Video On-Demand scopes in the same file carry a different prefix, `zoom_events:`, as in `zoom_events:read:ticket`.